The IT administrator of a small fabrication shop has no live integrations set up, only scheduled exports. She asks whether Claude can still investigate a defect and what data it would want.

The root-cause-capa skill in the Claude for Manufacturing plugin requires no connector and runs on exports alone. It reads these inputs:

- The consolidated dataset, historian (sensor and process history) exports and inspection exports from Microsoft 365.
- Lots, material receipts, supplier and purchase order from the ERP, Oracle NetSuite or Infor M3.
- Maintenance history from the CMMS, the maintenance system, through the `data-consolidate` skill. It is connector-sourced when a CMMS connector is live and export-sourced otherwise.
- The NCR, or nonconformance report, from the `ncr-writeup` skill.

The plugin's README calls scheduled exports the designed path, not a fallback. Connectors make the data fresher and are never mandatory.